**`reboot_device`, `sync_device` and `device_provision_template`**

`phone:write:reboot_device`, `phone:write:sync_device` and `phone:update:device_provision_template` are three Zoom Phone granular OAuth scopes for device operations. The first covers the Reboot a desk phone endpoint, the second covers Sync deskphones, and the third covers Update provision template of a device. The Zoom plugin in Anthropic's knowledge-work-plugins repository lists each of them in `granular-scopes.md` with an `:admin` and a `:master` form.

```
phone:write:reboot_device:admin
phone:write:sync_device:admin
phone:update:device_provision_template:admin
```